**`meeting_uuid` in Zoom webinar RTMS payloads**

`meeting_uuid` is the identifier that Zoom RTMS payloads use for webinars as well as for meetings. Developers who expect a webinar-specific UUID field look for `webinar_uuid`, but webinar payloads do not use it; the RTMS troubleshooting guide in the Zoom plugin calls this "a common gotcha." For webinars, the signature, the connection flow and the protocol are identical to those for meetings.